**Q: So my Managed Agents session logged `repository_authentication_error`, but it says "retrying" and the agent kept working. I figured it got my repo on a later attempt. Right?**

Don't assume that. In the Claude API's beta Managed Agents sessions, a `session.error` event of type `repository_authentication_error` means the repository host rejected the credentials, or required credentials and received none. For this error, `retry_status` is always `retrying`, and the reason is that the session keeps running without the repository.

```json
"retry_status": { "type": "retrying" }
```

The agent carrying on therefore doesn't show that the clone succeeded. Check `repository_url` to see which repository could not be cloned (it is null when the repository could not be identified), and review the credentials supplied for it.